**Getting Claude to act on Slack posts nobody tagged**

Teammates who post concrete requests in Slack may forget to mention Claude. Claude Tag decides for itself whether an untagged post warrants a reply, and a rule stored in channel memory (what Claude has saved about the channel) is one input to that decision. A post with no stated need, or one that a teammate has claimed, can still go unanswered. To tilt the judgment toward acting, send `@Claude remember for this channel: treat every top-level post as a task and pick it up without waiting for a mention.`